# The known-noise list in "Ship Your First Managed Agent"

Anthropic's GitHub repository anthropics/cwc-workshops contains a workshop sample called "Ship Your First Managed Agent". It is not maintained and does not accept contributions. The workshop supplies an on-call dashboard for a fictional e-commerce stack, whose Metrics, Logs and Deploys views run from mock data. An SRE Agent panel appears on every page and starts out offline. Participants bring it online in four parts on Claude Managed Agents, and the third part adds memory stores: team history and the agent's own notebook.

One file in the workshop, `memory-seed/known-noise.md`, is sample seed content for that SRE agent. Under the heading "Known noise", it introduces its entries as "Things that look alarming in the log and are not the cause of anything".

Three entries follow, all describing the fictional stack.

The first concerns the auth service, which logs `upstream identity-provider timeout` for a minute or two, a few times a week. The file explains that idp.internal blips, the circuit breaker opens and closes, and logins recover on their own. The event does not page, and the instruction is to ignore it unless it lasts more than five minutes.

The second covers `GC pause` warnings. On any service, those under 400ms are described as normal.

The third is the `healthcheck OK` debug line, which the file dismisses as "Volume only."

Two of the three entries carry a limit, five minutes for the auth timeouts and 400ms for the pauses, while the health check lines have none.